**More than up or down**

Aisha built a chat assistant for a property management office, with a green or red light beside each tool server. Her check paints anything that isn't connected red, so staff report outages for servers that are merely switched off or awaiting sign-in.

The Python Agent SDK gives finer detail. `ClaudeSDKClient.get_mcp_status()` returns one `McpServerStatus` per MCP server under `mcpServers`, and every entry always has a `name` and a `status`. The `status` is one of five strings: `"connected"`, `"failed"`, `"needs-auth"`, `"pending"` or `"disabled"`.

```python
LIGHTS = {
    "connected": "green",
    "failed": "red",
    "needs-auth": "amber",
    "pending": "amber",
    "disabled": "grey",
}

def light(server):
    return server["name"], LIGHTS[server["status"]]
```

Both keys are required, so Aisha can index them directly. The hyphen in `"needs-auth"` has to match exactly.